**Q: Our bootstrap server sends a marketplace token script to Claude Desktop on 3P, but it doesn't take effect until each person approves it. It worked silently when I tested with the local config file. What's different?**

The delivery route is what differs. The `credentialHelper` field of an `allowedPluginMarketplaces` entry, the executable that prints the marketplace access token, is a consent-required value. When a bootstrap server delivers it, the value applies only after the user approves it, unless machine-scoped device management set that server's address. The `trustBootstrapDelivery` key overrides that default.

A value set in an MDM profile, the local configuration file or the Enterprise Admin Console needs no approval, which explains your test. To avoid the approval step, use one of those three routes or set the bootstrap server's address through machine-scoped device management.